**Q: Am I right that labor rates and price-to-win evidence fall under GovTribe's pricing skill in Claude, and that it isn't meant for writing the proposal?**

That is right on both counts. The GovTribe plugin's `govtribe-pricing-data` skill is for GovCon (government contracting) labor rates, line items, staffing, pricing models or price-to-win evidence. Its description in the Claude marketplace listing rules out two uses: "Do not use for broad market research or proposal drafting."

So a request for labor rates or a pricing model suits this skill. Drafting a response to a solicitation goes to `govtribe-proposal-workflows`, and market sizing or forecasts go to `govtribe-market-intelligence`, both of which are part of the same plugin.